A university librarian has written an MCP tool that searches several catalogues one after another. He would like to announce each stage by name, along with how many stages there are, and needs the exact code.

The `build-mcp-app` skill in the mcp-server-dev plugin (anthropics/claude-plugins-official) shows this handler in its `apps-sdk-messages.md` reference:

```typescript
async ({ query }, extra) => {
  const token = extra._meta?.progressToken;
  for (let i = 0; i < steps.length; i++) {
    if (token !== undefined) {
      await extra.sendNotification({
        method: "notifications/progress",
        params: { progressToken: token, progress: i, total: steps.length, message: steps[i].name },
      });
    }
    await steps[i].run();
  }
  return { content: [{ type: "text", text: "Complete" }] };
}
```

The token comes from the client, in the request's `_meta`, and a notification is sent only when it is not `undefined`. Before each step runs, the handler reports the index as `progress`, the step count as `total` and the step's name as `message`.